Earlier versions of the computer use tool can draw a 400 error from Claude Opus 5.6 (`claude-opus-5-6`), no matter which model an application ran on before. A migration from Claude Sonnet 5 or from Claude Opus 4.1, 4.5, 4.6, 4.7, 4.8 or 5 involves two edits: one to the agent loop and one to the declaration. Whatever the starting point, the declaration in the Messages API request has to be the toolset `computer_toolset_20260801`.